**The spinner's `suffix` prop in a Claude Code mod**

`suffix` is the spinner prop that holds text shown after the spinner's word in Claude Code. A mod (v2.1.287 or later) sets it in a `ui.render` hook filtered to `{ component: 'Spinner' }`, passing `next` a copy of the event `e` with a new `suffix`. Claude Code's usual spinner is kept. With a counter `calls` at 2, the code below displays `Thinking · tool calls: 2…`.

```javascript
on('ui.render', { component: 'Spinner' }, async ($, e, next) => {
  return next({ ...e, props: { ...e.props, suffix: ' · tool calls: ' + calls + '…' } })
})
```